**Q: I assumed an agent in Claude Managed Agents is create-once: if I want to change it, I make a new one. Is that right?**

No. The lifecycle of an agent in Claude Managed Agents goes beyond creation and includes four operations: create, update, list-versions and archive.

Update is the one you were missing, and it means that you can change an existing agent. List-versions shows you the versions of an agent, so versioning is part of the agent lifecycle as well. Archive is the operation to look at when you are finished with an agent. Agent setup in Claude Managed Agents covers all four operations together with their parameters.